A chess-coaching app lets Claude reason more on hard positions and less on simple ones, adjusting the setting from move to move within one game. Its developer finds that reuse of the cached conversation drops each time the setting changes, and wonders whether the tool list and coaching instructions are lost too.

In the Claude API, changing thinking parameters always invalidates the messages part of the prompt cache. Whether more is lost depends on the model. The cache is a prefix ordered `tools` → `system` → `messages`, and some models render the thinking configuration ahead of the tools and system prompt. On those models, a thinking change invalidates the tool and system caches as well.

To preserve the cache, the app can pick its thinking parameters once per game and send the same values on every request. If it varies them, the messages cache is invalidated on every model.